Reaching the Video SDK client that sits underneath the Zoom Video SDK UI Toolkit is done with `getClient()`. An app that needs every participant calls `getAllUser()`, and one that needs only the current user calls `getCurrentUserInfo()`. Details about the session come from `getSessionInfo()`, and version info from `version()`. The Zoom plugin's ui-toolkit skill for Claude groups these five calls together as the toolkit's information methods.